Strangers offering marketing services and software demos write to a plumber all week long. He asks whether an email assistant will put these in front of him or write polite refusals for him to approve. The inbox-manager skill in Anthropic's Small Business plugin tells Claude to do neither. Cold sales pitches are filed as "Handled," the bucket that is reported to the owner only as a one-line count with categories. No reply is drafted, and the pitches are not surfaced. The skill's triage rules give the reason: owners get dozens of them, and every one surfaced costs credibility. The plumber's pitches stay out of both his action list and his queue of replies awaiting approval.